The fitness-tracker API behind a running-coach agent requires a login step that trades a stored secret for an access token. The simplest design lets the agent's own script make that trade.

With Claude Managed Agents (beta), that design exposes the token. A vault hides the stored secret behind a placeholder, but a token that sandbox code fetches with that secret comes back unredacted. The developer's application should perform the exchange itself and store the resulting token in the vault.

The second step happens at the fitness-tracker service, which issues the key. The agent can do anything that the key allows, so the key should carry only the permissions the agent needs. A coach that just reads workouts has no use for a key that can also edit or delete them, and hiding the value does not reduce what it can do.